**I'm only getting 20 records back from the Claude Code usage report and we have far more developers. How do I get the rest?**

Twenty is the default page size for the beta endpoint `GET /v1/organizations/usage_report/claude_code`. When the response contains `"has_more": true`, its `next_page` field holds a cursor token such as `"page_MjAyNS0wNS0xNFQwMDowMDowMFo="`. Send that value as the `page` query parameter:

```bash
curl -G https://api.anthropic.com/v1/organizations/usage_report/claude_code \
    -H 'anthropic-version: 2026-10-21' \
    -H "Authorization: Bearer $ANTHROPIC_API_KEY" \
    -d 'starting_at=2026-07-01' \
    -d 'page=page_MjAyNS0wNS0xNFQwMDowMDowMFo='
```

The token is opaque, so copy it from your previous response unchanged instead of building or decoding it. Repeat until `has_more` is false; `next_page` is `null` when no pages remain. Raising `limit`, up to 1000, reduces the number of requests.